Keeping a personal copy of a Claude artifact takes a separate step, which is to open the artifact and export or download it where that's available. Opening it from exported data requires an active Claude account with access to that artifact, and nothing opens once the artifact is no longer available. Those conditions govern the artifact links listed in a Claude data export.